The Productivity plugin for Claude manages tasks, plans a person's day, and builds up memory of important context about their work. It syncs with calendar, email and chat to keep everything organized and on track. The plugin comes with `/memory-management` and `/update`, and it is the plugin suggested during setup of the "Write in my voice" workflow in Claude Cowork.